A junior developer on an open-source project receives review reports as one flat list of thirty remarks. He cannot tell which ones need attention today, so he asks the maintainer to change the Claude Code plugin command that produces them.

The maintainer can borrow the last phase of `complete-review.md`, an example in the plugin-dev plugin's command-development skill (anthropics/claude-plugins-official). It sorts action items into three priorities and asks for concrete detail on each:

```markdown
**Phase 5: Recommendations**
Generate prioritized action items:
1. Critical issues (must fix)
2. Important improvements (should fix)
3. Nice-to-have enhancements (could fix)

Include specific file locations and suggested changes for each item.
```

Critical issues are labelled must fix, important improvements should fix, and nice-to-have enhancements could fix. The final line applies to all three tiers: every item is to say where in the files it applies and what change is suggested.